**Q: Our deployment defines `CMA_MCP__ALLOWED_HOSTNAMES`, but it's blank. A blank value is the same as unset, so the settings file wins, yes?**

An empty value still counts as set. On a self-hosted Claude Managed Agents server, the `CMA_MCP__ALLOWED_HOSTNAMES` environment variable overrides `mcp.allowed_hostnames` in the settings file whenever it is set, blank or not.

So when you allow hosts for workload authorization grants (beta), such as the MCP server, the authorization server and its token endpoint, editing the file is not enough. Change the variable too. After you restart, each server must log your `mcp.allowed_hostnames` list, which gives you a place to compare the logged hosts with the ones you intended.